**Roughly one turn in ten of our Claude Sonnet 5.5 sessions waits on a human for a while. That's rare enough to ignore when picking a cache duration, right?**

At one in ten it's too often to ignore. In Anthropic's 20-issue triage benchmark on Claude Sonnet 5.5, pausing 10% of turns (for 6 to 32 minutes, long enough for a 5-minute prompt cache entry to expire) made the 5-minute setting 54% more expensive than the 1-hour setting on average. The three runs ranged from 36% to 73% more.

At 5% of turns paused, the picture was much flatter: the 5-minute setting averaged 5% more, from 2% less to 12% more. That sits within run-to-run variation, because the randomly drawn pauses landed on small prefixes.